After her team enabled `CLAUDE_CODE_SUBPROCESS_ENV_SCRUB=1`, data engineer Lucia found that a migration script run by Claude Code had no database address, while her package index URL was still there but without its login.

Both results come from the subprocess environment scrub, which cleans credentials out of the processes Claude Code starts. On v2.1.251 and later it treats variables like this:

- `ANTHROPIC_API_KEY`, `AWS_SECRET_ACCESS_KEY` and `CLAUDE_CONFIG_DIR` are removed.
- `NPM_TOKEN` and `DB_PASSWORD` are removed because their names look like credentials.
- A `DATABASE_URL` containing a password is removed because its value looks like a credential.
- A `PIP_INDEX_URL` or `NPM_CONFIG_REGISTRY` containing a password survives as a URL, with the username and password cut out.

Since Lucia's migration depends on a removed variable, she needs the scrub unset for that work.